To read a list of telemetry destinations from a Terraform configuration, use the Anthropic Terraform provider, beta pre-release software that `terraform init` installs from the Terraform Registry under the source address `anthropics/anthropic`. The destinations come back in a read-only attribute list called `items`, with one entry per destination. The data source that produces this list is named `anthropic_beta_telemetry_destinations`.